**Q: If an agent using the Zoom plugin for Claude hits a 404 on Zoom's changelog link, I assume it's supposed to go looking for the page's new location. Right?**

That's right. The SDK Upgrade Guide in the partner-built Zoom plugin, found in Anthropic's knowledge-work-plugins repository, ends with a note addressed to LLMs and agents. If the Zoom changelog URLs return 404 or have moved, the note tells them to run a web search for "zoom developer changelog" or "zoom sdk changelog" to find the current location. The reason it gives is that Zoom occasionally restructures its documentation. The main URL that the guide lists is https://developers.zoom.us/changelog/, and it says to always check that changelog before any SDK upgrade.